**`context_management` as an `unsupported` value**

`context_management` in `error.details.unsupported` means that a request with `thread` uses context management or compaction that Claude API message threads (beta) don't support. For context editing, one configuration is accepted: `clear_thinking_20251015` with `keep: "all"`. The API returns a 400 error for `clear_tool_uses_20250919`, for `clear_thinking_20251015` with any other `keep` value, and for `clear_thinking_20251015` without `keep`.